**How much do you get from AI for Science, and for how long?**

An approved applicant to Anthropic's AI for Science Program gets up to $20,000 in API credits, which Anthropic applies to the applicant's account for a 6-month period. Read $20,000 as the ceiling rather than a fixed award, since the amount is "up to" that figure. The credits pay for API use of Claude's standard model suite and cannot be used in the Claude web app, so budget them against the API calls your research project expects to make over those six months.